A high school history teacher has a short planning period. After asking for leveled versions of a lesson, he dislikes staring at a screen without knowing what is underway or how far along it is.

The `k12-lesson-differentiation` skill in Claude for Teachers has instructions for keeping the teacher posted. Once the teacher's path is set, meaning the draft offer has been answered, Claude is told to say in one or two sentences what it is about to do. The skill's example reads: "I'll read your lesson, ground it in the standard and curriculum materials, design the three tiers, and build the worksheets."

A second instruction applies when a task-list or to-do tool is available. Claude is told to outline the skill's steps there as well, so the teacher can watch them check off. The only reason to skip that outline is that no such tool exists in the conversation.